**Cloud provider access and Claude Opus 5.6 retention**

Cloud provider access to Claude comes with a starting rule for Claude Opus 5.6: run the model with 30-day retention unless Anthropic has confirmed that your organization is eligible for zero data retention on that provider. Your account team is the place to ask. Amazon Bedrock offers an additional route, since AWS can confirm eligibility there too.